**Get-version as a scan check**

`GET /v1/organizations/plugins/{plugin_id}/versions/{version}` in the Claude Enterprise Plugins API returns a plugin version with its `content_scan`, so it serves as the way to wait for a content scan. A `null` `content_scan` means no scan exists to check. Otherwise, repeat the request every 30 seconds until `content_scan.status` is something other than `processing`. Most scans complete in about 1–2 minutes. The API enforces no time limit, so choose a cutoff of your own, for example 15 minutes.